Some changes to an Anthropic OpenTelemetry destination move its last-changed timestamp and some do not. Setting a header value always moves it, including when the new value is identical to the old, and so does an update that changes the list of workspaces. Two things have no effect on it: adding or removing one workspace on the list, and new results in `delivery_health`. This timestamp, which tracks configuration and state changes, is the `updated_at` attribute of the `anthropic_telemetry_destination` data source in Anthropic's Terraform provider.